The office internet provider of a pottery-studio scheduling app changes its public address overnight. Next morning the sole admin can't open the Claude Console and sees **Your current network can’t access this organization**.

IP allowlisting (beta) limits access to listed IP ranges, and it blocks organization admins on a disallowed address like anyone else. Owners of a Claude Enterprise organization are blocked too; there, the page appears on the web and in the desktop apps.

An optional way back in prevents this lockout. In the Claude Console it is the checkbox **Allow admins to access this settings page from any IP address**, and in claude.ai it is **Allow owners to access this settings page from any IP address**. Anthropic recommends keeping it selected. It opens only the allowlist settings, which is enough to add the new address.